**Fork subagents became the default in SDK sessions**

SDK sessions were brought in line with the terminal in version 0.3.302 of the TypeScript Claude Agent SDK: subagents of the fork type, written `subagent_type: "fork"`, became available without any opt-in. The change did not remove `run_in_background`, which was still offered. A developer who does not want forks in a session disables them by setting `CLAUDE_CODE_FORK_SUBAGENT=0`.